**How to build the earnings-annotated stock price chart**

These steps apply to the HTML report template of the earnings-preview-beta skill, part of S&P Global's partner-built plugin in anthropics/financial-services. The chart is a Chart.js line chart that marks how the stock reacted to each earnings report.

1. **Confirm that the annotation plugin is registered.** The vertical markers come from the Chart.js annotation plugin, and registration has to happen before any chart is created. The template's script block already does it:

```js
if (window['chartjs-plugin-annotation']) {
  Chart.register(window['chartjs-plugin-annotation']);
}
```

2. **Gather 1 year of daily closing prices** for the company being previewed.

3. **Work out each 1-day move.** Compare the close on the earnings date with the close on the next trading day.

4. **Pass the data to the helper.** Each earnings date becomes a dashed vertical line whose label gives the quarter name and the move. Positive reactions appear in green and negative ones in red. The template's sample call, with its date and price arrays abbreviated, is:

```js
createAnnotatedPriceChart('chart-price-annotated',
  ['2025-02-18','2025-02-19'],
  [170.5, 171.2],
  [
    { date: '2025-05-15', label: 'Q1 FY26', move: '+3.2%' },
    { date: '2025-08-15', label: 'Q2 FY26', move: '-1.8%' }
  ],
  'WMT'
);
```

5. **Label the figure.** Figures are numbered in sequence ("Figure 1:", "Figure 2:" and so on), and Figures 1-8 sit on pages 3-5. The Consensus Estimates table on page 2 has no number. Put "Source: S&P Capital IQ" under this chart, as under every chart and table.

The same green and red logic extends to values elsewhere in the report through CSS classes: `pos` is green (#0d7a3e), `neg` is red (#c0392b) and `neutral` is gray (#555). A fourth class, `highlight-row`, gives the subject company's row a light blue background.